# Reference card: what each field of an agent token means

Self-hosted Claude Managed Agents servers can attach a signed JSON Web Token (JWT), the agent identity token, to an agent's MCP calls. The MCP server or gateway that gets it is the receiver, and the issuer is the URL where you publish your public keys. The receiver accepts a request only when every required check below passes.

**Token header and signature**

| Item | Requirement |
|---|---|
| `typ` | Equals `agent+jwt` |
| `kid` | Matches the ID of a key in `<issuer>/.well-known/jwks.json`, or at the `jwks_uri` URL when the server sets one |
| Signature | Verifies under that key, using `RS256` for an RSA key |

**Required claims**

| Claim | Requirement |
|---|---|
| `iss` | Your issuer URL |
| `aud` | The receiver's own audience |
| `token_use` | `agent` |
| `exp` | In the future |
| `iat` | Not in the future |
| `agent_id` | Allowed by an access rule |

**Claims that need careful reading**

`jti` can legitimately appear more than once. The server signs a new token per tool listing and per tool call, yet one listing or call may span several requests that all present that token, so repeats must be accepted.

`actor_sub` and `actor_iss` can appear in a tool call's token when the server uses single sign-on. They name the caller that created the session. They are not evidence that this caller approved the call, because the model chooses each call. Tokens that can lack `actor_sub` include those for tool listings, those for a subagent's calls, and every token of a session created with the server API key. Where a rule depends on the caller, a tool call with no `actor_sub` should be refused.